The refresh lock in the `TokenBroker` class, the token cache from the Zoom plugin for Claude, is a shared promise stored as `refreshing`. `getToken()` calls `refresh()` only when no refresh is in flight, and a `.finally()` handler clears the field once the refresh settles:

```ts
if (!this.state.refreshing) {
  this.state.refreshing = this.refresh();
  this.state.refreshing.finally(() => { this.state.refreshing = undefined; });
}

return this.state.refreshing;
```

Any caller that needs a token while the refresh is running receives that same promise.